**`base64.standard_b64encode` in the Python vision example**

`base64.standard_b64encode(...)` does the encoding in Anthropic's Python vision example for the Claude Messages API. Its input is `httpx2.get(image_url).content`, the downloaded image bytes, and its output is turned into a string by `.decode("utf-8")`. The example imports `base64` and `httpx2` for this work:

```python
import base64
import httpx2

image_url = "https://platform.claude.com/docs/images/vision-example.jpg"
image_media_type = "image/jpeg"
image_data = base64.standard_b64encode(httpx2.get(image_url).content).decode("utf-8")
```

The resulting `image_data` fills the `data` field of an image block whose `source` has `"type": "base64"`.